Sensitivity label blocking (beta, Claude Enterprise plans) requires a Microsoft account with one of six Entra roles to connect a tenant: Global Administrator, Privileged Role Administrator, Compliance Administrator, Compliance Data Administrator, Security Administrator, or Azure Information Protection Administrator. Organizations using Privileged Identity Management should activate the role before signing in. Microsoft may ask for an admin's approval the first time. A Global Administrator or Privileged Role Administrator can give it while connecting; anyone else asks one of them to approve and then connects again.